**Q: I set `"transport": "socket"` for the language server in my Claude Code plugin and it validated fine. So the protocol runs over a socket now, and stdout is free for my debug prints, right?**

No. The optional `transport` field of an `lspServers` config names the communication transport and accepts two values, `stdio` (the default) and `socket`. Claude Code accepts `socket`, which is why your config passed, but it runs every language server over stdio regardless of that value.

As a result, the stdout protocol rules apply to all servers, including one configured with `socket`. Don't treat stdout as free for other output. Setting `socket` doesn't change how Claude Code talks to the server, so plan for a server that communicates over stdio.